Three jobs fall to a server that relays Claude traffic for a Swift app: accept standard Messages API requests, add a credential, and pass the requests on to `https://api.anthropic.com`. For the credential, the server can use a Developer API key or a Workload Identity Federation access token, sent in the form `Authorization: Bearer <credential>`. This is the contract for the proxy that an app reaches by choosing `.proxied` authentication in Claude for Foundation Models, a package in beta that targets the Foundation Models framework in Apple's OS 27 betas.